Moving from web search to web fetch on the Claude API does not mean starting over, because several mechanics are shared. Domain filtering, eligibility for Zero Data Retention (ZDR), turns that also include the application's own client tools, resuming after `pause_turn`, and the `server_tool_use` content block are all common ground. They belong to the category both tools fall under: server tools, which Anthropic executes.